**Q: I've written my self-reflection answers for the Claude Academy builders course. How do I turn them into the brief, and do I have to use Claude?**

Claude works, and so does any other AI assistant. In the "AI Fluency for builders" course, the drafting step for a builder brief (your reusable context document for AI) goes like this:

1. Open Claude or another AI assistant.
2. Tell it that you are a builder and want to create a reusable context document for future AI collaboration.
3. Share your self-reflection answers about your product, your role and your use of AI.
4. Ask it to draft a brief that you can paste into future sessions.